Plans for a new timetable service at a ferry ticketing operator include one automation step: when the project starts, a script lets Claude work on its GitHub code from Slack. The operator's organization keeps its data outside the US, and the developer wants to know whether that matters before writing anything.

It does. Such access comes from a Claude Tag Bundle, which can give Claude access to GitHub repositories wherever it is attached in Slack. Storing data outside the US makes an organization one with restricted changes, and organizations with restricted changes can't add repositories to a Bundle.

The planned step would have used the Claude Tag API (beta, Claude Enterprise organizations only) to send the current list plus the new repository. That is an addition, so this organization can't make it, and the step comes out of the plan.